**Why tidying the history can break a thinking agent**

Developers sometimes want to clean up conversation history before resending it, for example by shortening Claude's reasoning or copying it into new dictionaries. On the Claude API, an agent that uses thinking with tools cannot do this to the reasoning: the request fails with status 400. The parts under this restriction are the thinking blocks, content blocks whose type is `thinking`. Pass them back just as the API delivered them, with no modification and no rebuilding, along with the rest of the assistant's response.